**How to generate an Excel workbook with Claude's Excel Skill in Python**

This procedure follows the Claude Cookbook notebook "Claude Skills for financial applications" (October 15, 2025), which uses the Anthropic Python SDK 2.0.0 or later, the model `claude-sonnet-5-5` and the beta Messages endpoint.

**1. Define a helper that sends the request and saves the files.** The list of Skills goes into `container`. The functions `download_all_files` and `print_download_summary` belong to the cookbook's own `file_utils` module and are not part of the Anthropic SDK. `OUTPUT_DIR` is the local folder for results.

```python
from file_utils import download_all_files, print_download_summary

def create_skills_message(client, prompt, skills, prefix=""):
    response = client.beta.messages.create(
        model="claude-sonnet-5-5",
        max_tokens=4096,
        container={"skills": skills},
        tools=[{"type": "code_execution_20250825", "name": "code_execution"}],
        messages=[{"role": "user", "content": prompt}],
        betas=["code-execution-2025-08-25", "files-api-2025-04-14", "skills-2025-10-02"],
    )
    results = download_all_files(client, response, output_dir=str(OUTPUT_DIR), prefix=prefix)
    return response, results
```

**2. Write the prompt one sheet at a time.** State how many sheets you want and name them, for example "P&L Summary" and "Key Metrics". For each sheet, list the rows or metrics, the formulas (SUM, AVERAGE, MAX), the formatting (currency formats, bold headers, borders) and any chart, such as a bar chart of quarterly revenue. Store that text in `financial_dashboard_prompt`.

**3. Call the helper with the `xlsx` Skill.** The `prefix` argument is the prefix for the downloaded files.

```python
excel_response, excel_results = create_skills_message(
    client,
    financial_dashboard_prompt,
    [{"type": "anthropic", "skill_id": "xlsx", "version": "latest"}],
    prefix="financial_dashboard_",
)
```

**4. Confirm that a file arrived.** Print the summary, then report success only when the results list has an entry and the first entry succeeded.

```python
print_download_summary(excel_results)
if len(excel_results) > 0 and excel_results[0]["success"]:
    print("Financial dashboard Excel created successfully!")
```